# The shape of a Claude Code trace

A span is a timed record of one operation, and a trace is a tree of spans. Distributed tracing in Claude Code, a beta feature that is disabled by default, uses this tree to tie a user prompt to the API requests and tool executions it causes.

The root of the tree is `claude_code.interaction`, which opens when a user prompt starts a turn. Three kinds of children hang from it. Each API call appears as `claude_code.llm_request`, each tool call as `claude_code.tool`, and each hook execution as `claude_code.hook`. Hook spans are recorded only with detailed beta tracing.

Tool spans divide further. `claude_code.tool.blocked_on_user` covers the wait for a permission decision, and `claude_code.tool.execution` covers the run itself.

Delegated work sits below the execution span. When the Agent tool, or the legacy Task tool, launches a subagent, the subagent's `claude_code.llm_request` and `claude_code.tool` spans are placed under the `claude_code.tool.execution` span of that call. Code Mode follows a similar pattern: calls made from code go under the execution span of the `REPL` tool.

One case reaches back in time. A `PreToolUse` hook can defer a tool call, and Claude Code then stores the trace context of the turn in which the deferral happened. After the session is resumed and the tool runs again, its spans are added to the earlier turn's trace, as children of that turn's `claude_code.interaction` span.